**Validation rules for a respond payload**

*I'm writing a pre-send check for our Safety Cases API integration. What are the fields, and what's mandatory?*

The respond request in this beta API, which reports your findings on a Safety Case to Anthropic, takes three fields:

| Field | Required? |
| --- | --- |
| `determination` | Always |
| `policy_categories` | Only when `determination` is `violation` |
| `verdicts` | Never; it's optional |

Your check should accept `violation` or `no_violation` for `determination`. With `violation`, require one to four categories and block `benign` and `undetermined`, which return a 400 error. With `no_violation`, `policy_categories` should be absent or an empty list. Add `verdicts` only when you want to judge messages separately. A successful request closes the Safety Case, and you can't revise the response.